The Claude Code extension for VS Code or Cursor needs one more step after installation: open Claude Code and sign in. If the chat panel shows a sign-in screen, click **Claude.ai subscription** for a Claude plan that includes Claude Code, or **Anthropic Console** if you pay for API usage. You finish signing in from your browser.